**Is there a Claude Code hook for the moment it's about to ask me for approval?**

I keep clicking through the same permission dialog and want a script to step in right there.

**Answer:** Use `PermissionRequest`. This hook event fires when a tool call needs a permission decision, so Claude Code runs these hooks just as it is about to ask you. A hook that writes a JSON decision with `"behavior": "allow"` to stdout answers on your behalf. For a tool that requires user interaction, such as `ExitPlanMode`, the allow must also include `updatedInput`, or Claude Code ignores it and still shows the prompt.

Scope the hook's `matcher` tightly. An empty matcher or `.*` on an approving hook would auto-approve every tool permission prompt, file writes and shell commands included.